**Excalidraw MCP app for Claude: five tools, correct? What are they called?**

Correct, there are five. The Claude marketplace listing for the official Excalidraw MCP app, which creates interactive hand-drawn diagrams in Excalidraw, gives these tool names:

- `read_me`
- `create_view`
- `export_to_excalidraw`
- `save_checkpoint`
- `read_checkpoint`

All five names are written in lowercase with underscores between the words. Two of them, `save_checkpoint` and `read_checkpoint`, share the word "checkpoint," and only `export_to_excalidraw` has Excalidraw in its name. The remaining two on the Excalidraw app's list are `read_me` and `create_view`.